**I can list what the session produced. What's the step that puts a copy on my machine?**

Python SDK, Claude Managed Agents. My attempt at `files.data[0]` also crashed once when nothing came back.

**Answer:** Download by file ID, then write the returned content to a local path. Checking `files.data` first covers the empty list that crashed your script:

```python
files = client.beta.files.list(scope_id=session.id, betas=["managed-agents-2026-04-01"])

if files.data:
    content = client.files.download(files.data[0].id)
    content.write_to_file("/tmp/output.txt")
```

`client` is an `Anthropic()` instance, and `session` is the Managed Agents (beta) session whose outputs you want. The snippet saves the first listed file to `/tmp/output.txt`. Files can show up a few seconds after the session goes idle, so if the list is empty, list again after a short delay.